**I'm wary of `withOptions()` in the Anthropic Java SDK. If I raise the retries for one job, won't every other caller of my shared client inherit that?**

No. `withOptions()` has no effect on the client or service that you call it on. It returns a separate object with the modified configuration, meant for temporary use, and that object reuses the original's connection and thread pools:

```java
AnthropicClient client = AnthropicOkHttpClient.fromEnv();

AnthropicClient clientWithOptions = client.withOptions(optionsBuilder -> {
    optionsBuilder.baseUrl("https://example.com");
    optionsBuilder.maxRetries(42);
});
```

Requests sent through `clientWithOptions` go to `https://example.com` with `maxRetries` set to 42, while requests sent through `client` keep their existing settings. Be sure to use the returned value. The method is available on any client and on any service.